A participant who stops taking the study intervention can still stay enrolled for follow-up, particularly on safety and efficacy endpoints. A protocol writer may therefore document intervention discontinuation apart from withdrawal from the study, and should provide a dedicated Case Report Form (CRF) page recording when the discontinuation or withdrawal happened and its specific underlying reason. These recommendations appear in Section 7 of the NIH/FDA clinical trial protocol template found in Anthropic's anthropics/healthcare repository, where it supports the clinical-trial-protocol skill.